Reading the shared Activity Feed, the Compliance API's list of activity events at `GET /v1/compliance/activities`, does not tie you to one kind of key. Retrieval, filtering, and pagination all work with a scoped Compliance Access Key or with an Admin API key, as long as the key carries `read:compliance_activities`. Enable the Compliance API for the organization first, then create the key. Two kinds of organization skip key creation and use platform credentials: Claude Models on Google Cloud (Anthropic managed) and Claude Platform on AWS.